**Q: Now and then a tool call arrives from the Claude API missing a parameter I marked as required. Can I get the arguments to follow my schema?**

Turn on strict tool use by adding `"strict": true` to the tool definition. Each completed call then matches the tool's `input_schema`, the JSON Schema object that describes its parameters. Add this field next to `name`, `description` and `input_schema`:

```json
"strict": true
```

Strict tool use governs the shape of a completed call. Whether a call happens is a separate matter, controlled by `tool_choice`. On a model that doesn't accept forced calls, such as Claude Opus 5.6, `tool_choice` stays at `auto`, and the model might answer without calling the tool. Your code should therefore still check the response for a `tool_use` block.